**Letting SDK helpers carry a long turn past a pause**

A long turn can hit `max_tokens` or the server timeout before Claude finishes, and a Claude SDK tool runner left to itself stops there. To have the tool runner or the thread helper pick the paused turn up on its own, pass `resumption` through the SDK's beta Messages methods, which enables the Resumable Messages beta, and use the SDK's automatic resuming.